The privacy-legal reg-gap-analysis skill in Anthropic's claude-for-legal repository connects to other tools in two ways. Privacy policy inconsistencies flagged during PIA (privacy impact assessment) generation feed into it as known gaps. It is also the manual version of the analysis: it runs when someone points it at a change and does not track regulatory changes proactively. The regulatory-legal plugin, if installed, watches feeds and triggers the analysis automatically when something changes.